Volunteers maintain a food bank's scheduling site, and the lead wants an assistant that checks a change, builds the site and saves the work without someone typing each step.

The bash tool on the Claude API covers this development workflow. Claude names a shell command in a `tool_use` block, and the application runs it in a persistent session and sends back the output. In Python:

```python
tools=[{"type": "bash_20250124", "name": "bash"}]
```

Typical commands are:

- Tests: `pytest && coverage report`
- Builds: `npm install && npm run build`
- Git: `git status && git add . && git commit -m "message"`

Git has a second use in long-running agent workflows, where it can act as a checkpoint-and-recovery mechanism. Because the application executes whatever Claude requests, the session belongs in an isolated environment such as a container or virtual machine, running as the least-privileged user that can do the work.